"Prompting Claude Opus 5" is Anthropic's guide to how Claude Opus 5 differs from prior Opus models. Its six topics are response length and verbosity, user-facing progress updates, written deliverable length, task scope and over-verification, subagent control, and self-correction. As a model-specific guide, it describes what to change in a prompt for Claude Opus 5.